**Q: So in the single-agent-loop-kit support-desk example, every subagent gets absorbed into one loop, claims included?**

Not claims. The audit of 2026-10-08 in anthropics/single-agent-loop-kit gave the claims subagent the verdict "keep" with high confidence. In the example, an outside insurer, Harbor Mutual, owns the claims prompt and requires the claim record to be the customer's own conversation with its agent. The claims agent is also multi-turn with the user.

The plan accordingly leaves the claims prompt untouched. While most of the routing code goes away as other subagents are folded into the main agent, `handoff_to_claims` and `ClaimsSession` stay. The audit cited `subagents.py:62-65` and `claims.md:1-3` as evidence for the verdict.